A logistics manager in Dallas runs shipments between a warehouse in Texas, a distribution partner in Toronto and a supplier in Monterrey. He wants staff at all three sites to draft shipping notices with the same AI assistant, and he has kept a spare tool bookmarked in case one office turns out to be outside its reach.

For Claude, the spare is unnecessary on grounds of location. The United States, Canada and Mexico are all places where Claude can be accessed, so the Texas, Toronto and Monterrey teams are each in a supported country. To confirm this, he can open the Claude Help Center article "Where can I access Claude?", where Canada, Mexico and the United States each have their own entry in the list of supported locations.